**Boilerplate from fetched pages in a Claude research agent**

An agent that reads many web pages picks up a lot of boilerplate alongside the text it wanted, and all of it counts as input tokens once it lands in context. A Claude API application does better to stop that material before it gets there. The feature for this is dynamic filtering, found in the web fetch tool, and it is the matching lever whenever fetched pages drive input cost.